**Is there an undo after deleting a chat?**

*Before I run this against our Claude Enterprise data: if I delete the wrong chat with the Compliance API, how long do I have to bring it back?*

There is no such period. Any delete that succeeds is permanent, with no recovery window. A chat removed through the Delete chat endpoint can't be restored, and it disappears from list responses from then on. Verify the chat ID before sending the request.

Permanent does not mean exhaustive, though. A delete can leave related content behind. For example, deleting a chat leaves in place the code artifacts that Claude created in it, and those are removed with Delete code artifact.